**Q: I've read plenty of reports that just say things were "up and down." What counts as a good finding for the report-builder skill in Anthropic's small-business plugin?**

Its output template says each finding should name the specific record or group and the number. The template's sample report, a "Monday operating pack", shows this with lines such as "Portland did USD 6,100, down 22% year over year. Every other location is up."

That sample also notes that Portland's drop is four weeks running and suggests looking at staffing or local competition. The template points out that the summary names the location, gives the number, states how long the trend has run and proposes a next step. A line like "Sales were mixed", it says, would have said nothing.